**Where computer use fits**

Computer use, the feature that lets Claude control a desktop environment like a human would, suits three kinds of work: quality assurance (QA) testing, automating repetitive workflows, and exploring complex applications. QA testing is where it is particularly valuable, because that work means interacting with a user interface and verifying that everything behaves as expected. In these uses it can save substantial time while providing consistent, documented results.